**Do project uploads have their own delete endpoint?**

*I expected "delete project file" next to "delete chat file" in the Claude Compliance API, but I can't find it. What's available?*

One endpoint covers both. The Compliance API offers four content delete endpoints to Claude Enterprise organizations:

1. **Delete chat** removes a chat.
2. **Delete file** works on chat files and project files alike.
3. **Delete project document** removes one project document by its ID.
4. **Delete project** targets an entire project.

Two cautions apply to all of them. A successful delete is permanent, and no recovery window follows it. A delete also doesn't always remove all related content. For instance, Delete project leaves the Cowork scheduled tasks in a classic project, and Delete chat leaves code artifacts that Claude created in the chat. Each endpoint needs the `delete:compliance_user_data` scope.